**My router config keys handlers by path alone, so I gave "create skill" and "list skills" separate URLs like I do in my own apps. Does the Claude Skills API work that way?**

No. On the Claude Skills API, creating and listing share a path and the HTTP method decides which one runs. Two collection paths behave like this:

```
POST /v1/skills                        CreateSkill
GET  /v1/skills                        ListSkills
POST /v1/skills/{skill_id}/versions    CreateVersion
GET  /v1/skills/{skill_id}/versions    ListVersions
```

`POST` adds to the collection and `GET` reads it back, whether the collection is your skills or the versions of one skill. Key your handlers on method plus path, and the same logic covers both levels. These routes are out of beta and take no `anthropic-beta` header.